# Briefing: Tunnel Domains and Routing in the Anthropic Terraform Provider

**Subject.** The `anthropic_beta_tunnels` data source lists tunnels through the Anthropic Terraform provider, whose registry address is `anthropics/anthropic`. The provider is beta pre-release software, and Anthropic warns that breaking changes may require configuration updates. The tunnels come back in `items`, a read-only list of nested objects.

**The routing rule.** Each tunnel has a `domain` attribute, a hostname that Anthropic assigns. When the host of an MCP (Model Context Protocol) server URL is a subdomain of that hostname, the URL is routed through the tunnel. The match is on the host portion of the URL, and the documented condition is that the host be a subdomain of the `domain` value.

**Uniqueness.** No two tunnels share a `domain`: the value is globally unique. It is also never handed out a second time, and this holds even once the tunnel that owned it has been archived.

**Beta header.** Every request from this data source includes `mcp-tunnels-2026-06-22` in the `anthropic-beta` header. The provider's own `betas` are sent as well, and the data source's optional `betas` argument can add more values alongside both.

**Reading the domains.** The following configuration collects the hostname of every tunnel returned:

```hcl
data "anthropic_beta_tunnels" "current" {}

output "tunnel_domains" {
  value = [for t in data.anthropic_beta_tunnels.current.items : t.domain]
}
```